The address `https://api.anthropic.com` shows up twice when an AWS workload federates into the Claude API with STS tokens. First, the workload passes it to `GetWebIdentityToken`, an API available only on regional STS endpoints, as in this Python call with boto3:

```python
sts = boto3.client("sts", region_name="us-east-1")
resp = sts.get_web_identity_token(
    Audience=["https://api.anthropic.com"],
    SigningAlgorithm="RS256",
    DurationSeconds=300,
)
```

Second, the Workload Identity Federation (WIF) rule on the Anthropic side matches whatever audience was passed. The example rule records it as `"audience": "https://api.anthropic.com"`, which is the `audience` field under `match`.